**What the prefix check compares in a tool**

The prefix check of preserved thinking on the Claude API tests whether the conversation before a replayed `thinking` block is unchanged, and it treats each tool as its full definition. Three parts count: the name, the description, and the `input_schema`. A description is therefore not harmless wording. On a model that runs the check, such as Claude Fable 5.1, altering the description of a single tool invalidates every thinking block produced before the change.